A teacher who wants actual .pptx and .docx files from a photographed textbook page gets them through file creation in Claude Cowork, which returns the slide deck and the leveled reading handouts in those formats. One check comes before sending the prompt: confirm that the model picker shows Opus 5.5, the Claude model meant for this combination of close page reading and finished files.